`ask-caisey.md` in Anthropic's Claude for Financial Advisors plugin tells Claude which `citations` list to draw on when it cites a value from CAISey, CAIS's assistant. The entry must come from the answer that supplied the value, never from another answer's list. The file gives its reason: one `citation_id` has pointed at two different pages in two answers.